An object can exist on Claude Platform while Terraform has no record of it. This mismatch can follow an apply that was interrupted, a connection that dropped, or a server error during creation with the Anthropic Terraform provider. A failed create therefore doesn't prove that nothing was made: the object may be real and simply absent from Terraform state.